**All I changed was the model name, from Claude Sonnet 4.6 to Claude Opus 5.6, and now every call returns a 400. We send a thinking budget. Is there a compatibility switch?**

No. Claude Opus 5.6, like every Claude 4.7 or later model, rejects requests where `thinking.type` is `"enabled"`, and that is the type a fixed `budget_tokens` budget uses. You can't keep or regain a budget on that model.

Remove `budget_tokens`, switch to adaptive thinking, and set depth with effort. In the Python SDK, the arguments to `client.messages.create` become:

```python
thinking={"type": "adaptive"},
output_config={"effort": "high"},
```

Choose the effort level from your model's recommendation and your own evaluations, not by converting the old budget. These models also return empty thinking text until `display` is `"summarized"`.